**Worked example: following a shared deck with Pitch**

Suppose a project lead has a finished presentation, wants to send it out, and wants to learn afterward who looked at it. Pitch, a plugin listed in the Claude marketplace (claude.com/marketplace/plugins/pitch), addresses this case: it lets people create, edit and share presentations from Claude, then see who engaged with them. The steps below match the lead's needs to the plugin's stated abilities and to its tools by name.

1. **Getting oriented.** The listing says that users can search their decks, reuse their content and organize their workspace. The tools for workspace information are `get-workspace-info`, `list-teamspaces`, `get-teamspace`, `list-folders` and `list-workspace-members`.

2. **Sharing.** Setting up share links is another listed ability. The tool named for making a link is `create-presentation-link`, and `list-presentation-links` is the one named for listing links.

3. **Checking engagement.** The listing also says that users can track engagement. Three tools are named for activity on a link. One refers to analytics, `get-presentation-link-analytics`. The other two refer to visits: `list-presentation-link-visits` in the plural and `get-presentation-link-visit` in the singular.

All five sharing and engagement tools contain `presentation-link` in their names, which makes them easy to pick out. Two further tools, `get-job` and `list-pitch-skills`, also come with the plugin and belong to none of the three steps above.